**Trimmed text and tidied arguments belong outside the history**

A chat UI may strip whitespace from Claude's reply before display, and an executor may coerce a tool argument before calling a function. The stored transcript should see neither change. Keep the cleaned arguments for execution, but resend the `tool_use.input` that the Claude API returned, along with untrimmed text blocks and the `messages` array as originally sent. Claude Haiku 5.5, Sonnet 5.5 and other models with preserved thinking verify thinking blocks against the earlier conversation and drop or reject them on a mismatch. The practice is known as storing and echoing wire bytes.